`eager_input_streaming`, the Claude API tool field that streams tool input without buffering, should be left off in three situations. On a non-streaming request it is ignored. On server tools such as `web_search`, `code_execution` or `mcp_toolset` it is not a valid field. It should also stay unset when the client has no way to handle invalid JSON, because turning off buffering changes the API's validation guarantee.